The head of a four-person sales team at a staffing agency notices that her week splits into recurring chores: compiling names to approach, reading up on a company before dialing in, and deciding which website inquiries deserve a reply. She wonders whether one tool inside Claude covers them.

Lusha's listing in the Claude marketplace recommends the Lusha plugin for four uses that line up with those chores. They are building prospect lists, researching accounts before a call, qualifying inbound leads, and natural language prospecting inside Claude. An inbound lead is a potential customer who came to the business first, and qualifying one means judging its fit. Natural language prospecting means asking for potential buyers in ordinary words, as in the listing's example "find me [title] at [company type]". The recommendation is the listing's own.